**Catching up on a public channel without posting in it**

Back from vacation, a designer wants a recap of #product-feedback but would rather not post her catch-up question in front of everyone.

A direct message with Claude Tag, which is Claude in Slack, can answer questions about a public channel. She names the channel in the DM:

```text
summarize the last week of #product-feedback
```

Claude's Slack search covers the workspace's public channels from a DM the same as from a channel. The DM keeps the answer private, but it doesn't give Claude broader reach.

One exception affects where you ask. Workspace search is unavailable in channels that include guests. If the designer had tried this in a project channel with a guest in it, the search would not be available there, so she should ask from a DM or from a channel without guests.